**Events a budget-capped session accepts (Claude Managed Agents, beta)**

`user.tool_confirmation`, `user.tool_result`, `user.custom_tool_result` and `user.interrupt` are the only events a Claude Managed Agents session accepts while it is at or over its budget. A budget is an optional hard spend ceiling, set when the session is created and measured at public list rates. These four events are allowed because they settle work that is already in progress. An event that would start new work, such as `user.message`, is rejected with a 400 error, and the error names the list of accepted events.